The board-minutes skill of Anthropic's corporate-legal plugin loads its context from the practice profile at `~/.claude/plugins/config/claude-for-legal/corporate-legal/CLAUDE.md`, under the heading `## Board & Secretary`. It reads four things there. The first is the minutes format, which is long-form narrative, action minutes or hybrid. The second is the minutes template extracted from seed documents, covering structure, resolution language and header format. The third is board composition and committees, and the fourth is what written consents are used for and any limits on them.